**GitHub Actions OIDC `sub` value: same string for pushes, PRs and deployments?**

No, it changes with the trigger. The `sub` (subject) claim in a GitHub Actions identity token records both the repository and the context that started the run:

- A push to a branch produces `repo:<owner>/<repo>:ref:refs/heads/<branch>`.
- A pull-request run produces `repo:<owner>/<repo>:pull_request`.
- An environment-gated deployment produces `repo:<owner>/<repo>:environment:<name>`.

So a push to `main` in `your-org/your-repo` yields `repo:your-org/your-repo:ref:refs/heads/main`, while a pull request in that repository yields `repo:your-org/your-repo:pull_request`. The difference matters for Workload Identity Federation with the Claude API, because your Anthropic federation rule matches against `sub` to decide which workflow runs can exchange their GitHub token for an Anthropic access token.